To see request and response detail from a Claude SDK while debugging tool execution, switch on the SDK's own logging from the shell. This works for three languages: Python, TypeScript and Java. In Go, Ruby, C# and PHP the setting isn't read. The variable is `ANTHROPIC_LOG`, and `debug` yields more output than `info`.

```bash
export ANTHROPIC_LOG=debug
```